**Q: If I deploy Claude apps gateway from an ECR tag, what stops someone pushing a different image under that same tag later?**

Immutable tags do. When the Amazon ECR repository is created with tag mutability set to `IMMUTABLE`, the `<version>` tag you pin at deploy time can't be quietly redirected to another image afterward. Anthropic's AWS example creates the repository this way and also turns on scanning at push:

```bash
aws ecr create-repository --repository-name claude-gateway \
  --image-tag-mutability IMMUTABLE \
  --image-scanning-configuration scanOnPush=true
```

After that, sign Docker in to the registry using `aws ecr get-login-password`, then push the image as `claude-gateway:<version>` under your account's ECR address. The example is a working setup for customer-managed infrastructure, not a supported production deployment.